**Q: A colleague told me that with the Helena by Enrich Labs connector you only get the other agents, like Kai or Paul, on an Enterprise plan. True?**

Your colleague's account matches the Claude marketplace listing. In the Helena by Enrich Labs connector, which links Claude to an autonomous AI marketing agent, Helena is the default agent. The listing says that Enterprise plans can also route requests to four other agents, each with its own area:

- Angela, for email
- Kai, for social listening
- Sam, for SEO and content
- Paul, for paid advertising

Routing to these four is described only for Enterprise plans.